**Q: We turned on the Compliance API today, but the Admin API key we've had since before that still can't pull the Activity Feed. Is it a propagation delay?**

Waiting will not help. `GET /v1/compliance/activities` accepts `read:compliance_activities` or `read:org_audit`, and a Claude Console Admin API key (`sk-ant-admin01-...`) created while the Compliance API was not enabled for the organization does not carry `read:compliance_activities`. The result is a 403 `permission_error`.

The other common route to this error is a Compliance Access Key (`sk-ant-api01-...`) created without that scope, whose scopes cannot be changed later.

You have two fixes: create a new Compliance Access Key that includes `read:compliance_activities`, or use a Console Admin API key that carries the scope, such as one created now that the Compliance API is enabled.